Suppose spans that the Claude for M365 add-in sends to your OpenTelemetry collector should show that they come from alice@example.com on the platform team. Your bootstrap endpoint, which returns configuration to the add-in as JSON, can answer with this body:

```json
{
  "otlp_endpoint": "https://otel-collector.example.com",
  "otlp_resource_attributes": "enduser.id=alice@example.com,team.name=platform"
}
```

Both labels sit inside one JSON string, because `otlp_resource_attributes` has to be a string rather than an object or an array. This works in deployments where users do not sign in with a Claude account.